A future in which AI takes on more implementation details, leaving engineers to spend more of their attention on high-level architecture, innovation and customer-centric problem solving, was one company's outlook in Anthropic's customer story about Claude Code. That company was changing processes across its whole organization to make its AI tools more effective, so that people and AI systems would get better together. It was Ramp, the financial operations platform.